**Handing Claude a sentence to finish**

Skipping a preamble, or forcing a reply to open in a fixed format, is possible on Claude 4.5 and earlier models that aren't retired: write the beginning yourself and let Claude continue it. In the Messages API, that beginning must be an `assistant` message and must be the final item in `messages`; anywhere else it has no such role. The response leaves your words out, so your code puts them in front of the returned `text`. This final `assistant` message is called a prefill.

```json
[
  {"role": "user", "content": "Can you describe LLMs to me?"},
  {"role": "assistant", "content": "An LLM is"}
]
```